**Passing the session secret as an argument**

After an SDK poller claims a session in self-hosted Claude Managed Agents (beta), the worker still has to receive that work item's secret, and an environment variable is not the only way to deliver it. In place of `ANTHROPIC_WORK_SECRET`, your code can supply the secret directly to the method that handles the item:

| SDK | Method | Argument |
| --- | --- | --- |
| Python | `handle_item()` | `work_secret` |
| TypeScript | `handleItem()` | `workSecret` |
| Go | `HandleItem()` | `WorkSecret` |

The secret belongs only with the worker serving that session and should never be logged.